**Our firewall blocks api.anthropic.com. Can Claude Desktop still find its updates without us opening that host?**

Yes. In the managed configuration for Claude Desktop on third-party (3P) deployments, set `updateViaUpdatesHost` to `true`. The app labels this key "Check for updates on releases.claude.com". It is a boolean, defaults to `false`, and has been available since version 1.26832.0. With it on, Claude Desktop reads its update feed from `releases.claude.com`, so `api.anthropic.com` can stay blocked.

The key moves only the feed. Claude Desktop still downloads the installer itself from `downloads.claude.ai`, so keep that host open on your firewall along with `releases.claude.com`.